**Q: A colleague told me to save Claude Fable 5 for the important jobs because it eats more of my usage. Is she right?**

She is. In its July 16, 2026 article on Claude Cowork, Anthropic says Claude Fable 5 spends more time thinking and uses more of your usage limits. It adds that this may be worth it on work that is time-consuming or costly to get wrong. Anthropic's recommendation is to reserve Claude Fable 5 for your most important work, especially jobs that use multiple tools and require a series of judgment calls. For everyday tasks handled in quick passes, the article points to Claude Sonnet 5.